`OTEL_LOG_TOOL_DETAILS` is the environment variable that controls whether Claude Code includes `tool_parameters` in its OpenTelemetry tool_result events. Starting with Claude Code 2.1.85, that field is gated behind the variable and appears only when it is set to 1:

```
OTEL_LOG_TOOL_DETAILS=1
```

Without that setting, tool_result events from 2.1.85 onward leave `tool_parameters` out.